**Which scheduled tasks survive a GitHub disconnection**

Two kinds of scheduled task on a GitHub account's repositories are treated differently in Claude Code on the web. Those run under Claude's agent identity get turned off, while members' own tasks are left on. Before Claude Code 2.1.334 (December 1, 2026), members' tasks were turned off as well. The action that triggers this is unlinking the GitHub account.